Some of the reports a policy researcher has saved are filed in the wrong place, several need their details corrected, and he keeps adding more. His documents are in Reader, and the Readwise plugin for Claude gives Claude six tools for handling them. To find a report there is reader_search_documents, and to see the collection there is reader_list_documents. A single item can be inspected with reader_get_document_details. New material goes in through reader_create_document. Misfiled reports are relocated with reader_move_documents, and reader_bulk_edit_document_metadata edits metadata, the descriptive information attached to documents, in bulk. Between them these six Readwise plugin tools cover finding, adding, inspecting, moving and editing Reader documents.